**Which speed edit preserves the token on a retry you send yourself?**

Removal does, and addition doesn't. After a refusal on the Claude API, an application that builds its own second request to a fallback model can take out the `speed` field with its credit token still valid, and the result is a standard-speed retry. Putting `speed` on a retry whose original request lacked it means the credit token is no longer valid.